A developer is building a bedtime story generator as a .NET console app. After the user types a prompt, the screen stays blank until the whole story is done, and she wants the program to receive the reply piece by piece.

The Claude API C# SDK handles this with streaming. She passes a `MessageCreateParams` object to `client.Messages.CreateStreaming(parameters)` and walks the result with `await foreach`. Each item is a `RawMessageStreamEvent`, one event in the reply as it is produced, so her code can act before the story is finished.

```csharp
var parameters = new MessageCreateParams
{
    Model = "claude-opus-5-6",
    MaxTokens = 64000,
    Messages = [new UserMessageParam { Content = "Tell a bedtime story about a fox" }]
};

await foreach (RawMessageStreamEvent streamEvent in client.Messages.CreateStreaming(parameters))
{
    if (streamEvent.TryPickContentBlockDelta(out var delta) &&
        delta.Delta.TryPickText(out var text))
    {
        Console.Write(text.Text);
    }
}
```